**Worked example: composing organization instructions for Claude**

Owners and Primary Owners on Claude Team and Enterprise plans can write organization instructions, which Claude follows for everyone in the organization in chat, Claude Cowork, and Claude Code. The text below gathers sample wording for five common uses. An owner would keep the lines that fit and adapt them.

```
Address the team as the Acme Platform team. When users ask about
'our product,' they mean Acme Cloud.

Respond in formal English. Use active voice. Avoid contractions and emojis.

Prefer concise responses under 300 words. Use bullet points for lists
with three or more items.

Our team works in healthcare claims processing. When users mention
'claims,' they're referring to insurance claims, not legal claims.

Don't include customer names, account numbers, or other personally
identifiable information in responses or generated artifacts.
```

In order, the lines cover team identity, communication standards, response formatting, domain context, and a data handling reminder. A sixth use, referral guidance, tells Claude to direct HR policy questions to an HR contact address rather than give specific policy advice.

Each line is concrete. The communication line names the register, the voice, and the things to avoid, where a vague instruction such as "be professional" would not say what is wanted.

To apply the text, the owner finds the Organization instructions section, enters it in the text area, and clicks "Save changes." The text area accepts at most 3,000 characters, and this sample is well under that maximum. The saved change may take up to an hour to take effect across Claude products.